Looking up one organization member from the command line takes a user ID and an API key. With the ID stored in `USER_ID` and the key in `ANTHROPIC_API_KEY`, this curl command fetches the member from the Claude API:

```bash
curl https://api.anthropic.com/v1/organizations/users/$USER_ID \
    -H 'anthropic-version: 2026-10-21' \
    -H "Authorization: Bearer $ANTHROPIC_API_KEY"
```

The key is sent after the word `Bearer` in the `Authorization` header. The endpoint being called is Get User, whose route is `GET /v1/organizations/users/{user_id}`.